**Can an existing capacity commitment serve Claude Sonnet 5.6 traffic?**

Not if it's a Priority Tier commitment. An organization that runs Claude Sonnet 4.6 under one, and wants to upgrade, has to work out capacity for the new model with that commitment left out of the calculation. The same holds for anyone starting from Claude Sonnet 4.5, Claude Sonnet 4 or Claude Haiku 4.5. The reason is that Claude Sonnet 5.6 has no support for Priority Tier.